Go SDK 1.65.0 is the version requirement attached to the non-beta Files API on Claude Platform. On that version or any later one, a Go program calls `client.Files` with no beta header, because the Files API is out of beta. That covers `client.Files.Upload` as well as the service's `List`, `Delete`, `Download` and `GetMetadata` methods. Older code that sends the `files-api-2025-04-14` beta header can be migrated off it.